**Per-request client capabilities**

Per-request client capabilities are the SEP-2575 replacement for negotiating capabilities once during Model Context Protocol (MCP) initialization. A client MUST state its capabilities on every request it sends, using the `_meta` key `io.modelcontextprotocol/clientCapabilities`. The server is then fully informed about which optional features the client can handle for that particular transaction. SEP-2575, "Make MCP Stateless", was created on 2025-06-18 and has Final status; it records the design as accepted, while the current MCP specification sets the authoritative rules.